`anthropic_beta_claude_tag_slack_channel`, the Anthropic Terraform provider's resource for a Claude Tag Slack channel, cannot always clear the settings that a configuration omits. The API can refuse to clear `guest_policy`, and it does refuse to clear an `environment_id` that names a restricted runner pool. In either case the apply fails and changes nothing. Adding the stored value to `settings` resolves the failure.